**Our company wiki sits behind a private MCP server. Must I switch to a self-hosted sandbox so my agent can use it?**

Switching wouldn't solve it. In Claude Managed Agents (beta), Anthropic makes the connection to the agent's MCP servers. The worker, the program you'd run to execute tool calls in a self-hosted sandbox, doesn't make that connection.

For a private MCP server, such as one fronting a wiki or an internal ticket system, you can use an MCP tunnel. Tunnels work with a cloud environment and with a self-hosted sandbox, so you can stay where you are.

Two limits matter. MCP tunnels are in research preview and require an access request. They're also available only on the Claude API, not on Claude Platform on AWS or Claude Models on Google Cloud (Anthropic managed).